Claude for Excel asks for confirmation when Claude proposes a risky operation, and the request comes before the operation runs. Users of the Excel add-in should review these confirmations carefully, especially for files from external sources such as downloaded templates, vendor files, and data imports. Such files can contain prompt injections, hidden instructions that try to trick Claude into taking unintended actions.